Speaking to Claude, having text read aloud, or scheduling work that runs on your own computer needs no extra Owner approval in a Claude Enterprise organization under the HIPAA configuration. The features involved are voice dictation, transcription, voice mode, read-aloud, and local scheduled tasks in Cowork and the Code tab of Claude Desktop. The Business Associate Agreement (BAA) with Anthropic covers all of them in local Claude Code and Cowork sessions. A feature inside Cowork or the Code tab appears once an Owner has turned on that product. Scheduled tasks that run in the cloud are different: they are not available.